The single most common way a lawyer loses credibility before a court, in the judgment of one Claude skill for litigators, is a citation that backs only part of a claim. Nothing in it is made up: both the cite and the passage are real, yet the passage fails to support the proposition as the brief states it. The `brief-section-drafter` skill of the litigation-legal plugin, in Anthropic's claude-for-legal repository, labels this the "misgrounded citation" failure mode.